**Q: I'm writing a config validator for our Claude API wrapper and was going to treat every model as eligible for Priority Tier. Reasonable shortcut?**

Use an allowlist instead, because service tiers are available only on select models. Through the Messages API on the Claude API, there are seven: Claude Fable 5, Claude Opus 4.8, Claude Opus 4.7, Claude Opus 4.6, Claude Opus 4.5, Claude Sonnet 4.6, and Claude Haiku 4.5. Your validator should also separate "supported" from "committed." Priority Tier, the prioritized alternative to best-effort standard tier, requires an existing capacity commitment tied to a specific model version. Service tiers are legacy and Anthropic has stopped selling those commitments, so a supported model with no commitment behind it won't get priority handling.